The manager of a bike repair shop likes the wording of an upcoming email but wants it to look designed, so he asks, "can you make me a Canva version of the Jun 5 email?" The social-content-engine skill in Anthropic's small-business plugin tells Claude to redirect rather than generate it, even on an explicit request. The skill's gotchas file supplies the wording: "This skill keeps emails as text-only because the Canva email path produces placeholder graphics. If you want a Canva-designed email, build it directly in Canva and I can help you write the copy here." The reply does three things: it explains why emails stay text-only, points the owner to building the design in Canva himself, and offers help with the copy.